During code review on a crossword clue generator, one engineer sees a new `cache_control` field and leaves a curious comment: if the API can skip reprocessing our opening text, what is it keeping, and for how long?

The field enables prompt caching, which reuses an already-processed prompt prefix on the Claude API. The feature is eligible for zero data retention (ZDR), although restrictions apply to Covered Models.

Under ZDR, prompts and Claude's outputs are not stored. Two derived things are kept temporarily: KV cache representations and cryptographic hashes. Both are held in memory for the cache's time to live (TTL) and are promptly deleted after it expires. The TTL is 5 minutes by default, refreshed whenever the cached content is used, and a 1-hour duration is available at additional cost.